**When `memory_toolset_20261030` tools are offered to a thread**

The tools of `memory_toolset_20261030`, the memory toolset of Claude Managed Agents on Amazon Bedrock (beta), are offered to a thread only under two conditions. The thread's own agent must have an entry that enables the tool, and the session must have a `memory_store` resource. A tool that writes has a third condition: a store must be attached `read_write`.